Since there is no Claude model on which self-hosted sandboxes have left beta, a request that uses them has to opt in to the feature. That is true whichever model the agent is configured with. The opt-in mechanism is a beta header, which unlocks features that are not yet in the standard API. For Claude Managed Agents sessions whose tool calls run on your own infrastructure, the required header value is `managed-agents-2026-04-01`.